# Decision guide: moving files to and from an agent on self-hosted Claude Managed Agents

This guide covers the Files API on a self-hosted Claude Managed Agents server, where it is in preview.

**Do you have access to the self-hosted product?** If not, contact your Anthropic account team. Members of a Claude Console organization with existing access sign in to the Console and switch to that organization.

**Should the agent read an image or a document?** Upload it once and use its ID in an `image` or `document` block of a message. The server then adds the file to the session's model requests. The same ID serves further messages or sessions without another upload.

**Should the agent work on the file in its sandbox?** Attach the file as a session resource. It shows up under `/mnt/session/uploads` and is read-only there.

**Does a client need results back?** Files that the agent writes under `/mnt/session/outputs` are downloadable, and the server informs the agent of that directory.

**Does a client need the original upload back?** The Files API won't return it. For uploads, clients can list, read metadata, and delete, but downloading is not allowed.

**Will sandbox copying work in your setup?** The two `/mnt/session` paths depend on the server copying files, which varies by how sandboxes run:

| Setup | What copying requires |
|---|---|
| Docker Compose | Nothing extra; it starts when the Files API is turned on |
| Kubernetes | Turning on copying as an additional step |
| Workers you start yourself | A different way to move data in and out |

A Kubernetes team that wants an agent to return a revised version of an uploaded file needs both a file store, the bucket holding file contents, and copying turned on.